**Catching edge cases you didn't think of**

Robust code has to cover edge cases, including ones that didn't occur to you at the start. Claude Code helps with this when you have it propose test cases first, implement the relevant ones, and then write code until they pass. Expect to invest more effort at the beginning, with a dramatic gain in how effective Claude is. The approach that makes this trade is the test-driven development workflow.